**Maintainer privileges (MCP Contributor Ladder)**

Maintainers are the trusted stewards of the Model Context Protocol (MCP) project, each taking operational responsibility for specific areas. SEP-2148, the Final process proposal created on 2026-01-15, grants them five privileges: merge privileges for the areas they own, the ability to sponsor new Maintainers, participation in roadmap and prioritization discussions, release participation, and a listing in `MAINTAINERS.md`. The merge privilege is scoped to the Maintainer's owned areas.